Arjun's laptop has several JavaScript runtimes installed, and he wants his agent script to use a specific one. He also wants Ctrl+C to cancel the work in progress.

Both are options of `query()` in the TypeScript Agent SDK. `executable` chooses the JavaScript runtime: `'bun'`, `'deno'` or `'node'`, auto-detected by default. `executableArgs` (default `[]`) passes arguments to that executable. `abortController` takes an `AbortController` for cancelling operations.

```typescript
import { query } from "@anthropic-ai/claude-agent-sdk";

const abortController = new AbortController();
process.on("SIGINT", () => abortController.abort());

for await (const message of query({
  prompt: "Tidy the imports",
  options: { executable: "node", abortController },
})) {
  console.log(message);
}
```

Two more entries in the same `Options` object may help as the script grows. `betas` (an array of `SdkBeta`, default `[]`) enables beta features, and `hooks` (default `{}`) registers hook callbacks for events.